A corrected container memory limit should be delivered as a pull request against the infrastructure repository, and the live Kubernetes deployment should not be hot-patched, that is, changed directly while it runs. This is how an out-of-memory incident gets resolved once triage has shown that the limit was below the service's documented working set. The prescription and its warning close the sample OOM runbook, `oom.md`, which Anthropic ships with the Claude Managed Agents example data in the claude-cookbooks GitHub repository.